Desktop Commander, a Claude extension with local file and terminal access, is presented by its marketplace listing as a way to bridge technical skill gaps. The listing's claim is that it provides "full command-line superpowers through an interface that understands your intent and handles complexity automatically." In other words, the listing says the user states what they want and the extension takes care of the command-line detail.